Jane's code review plugin for Claude Code works on her own machine, and she is ready to share it with strangers. She wants to know what to tell them about it in the manifest.

For distribution, the plugin-dev manifest reference offers a recommended `plugin.json` with eight metadata fields: `name`, `version`, `description`, `author` (holding a name and email), `homepage`, `repository`, `license` and `keywords`.

```json
{
  "name": "code-review-assistant",
  "version": "1.0.0",
  "description": "Automates code review with style checks and suggestions",
  "author": {
    "name": "Jane Developer",
    "email": "jane@example.com"
  },
  "homepage": "https://docs.example.com/code-review",
  "repository": "https://github.com/janedev/code-review-assistant",
  "license": "MIT",
  "keywords": ["code-review", "automation", "quality", "ci-cd"]
}
```

The `homepage` field links to documentation, while `repository` points to the source code. `license` takes an SPDX identifier, and `keywords` are tags used for discovery and categorization.